**Does a Skill on claude.ai have internet access?**

*Yes or no?*

It depends on settings. An Agent Skill, meaning a package of instructions and optional scripts that Claude loads when relevant, can have full network access, partial access or none at all on claude.ai. User or admin settings determine which of the three applies. A script that reaches a website under one configuration may therefore fail under another, so check those settings if your Skill needs the network. The support article "Create and edit files with Claude" covers the details. This variable behavior is specific to claude.ai: Skills on the Claude API never have network access, and Skills in Claude Code have full access.